**Q: Python MCP client here. How do I get real Python objects from JSON resources but strings from text ones?**

Branch on the MIME type after you fetch the resource. In a Model Context Protocol (MCP) client, a resource is data that the server exposes under a URI, and `resource` below is the first element of the response's `contents` list:

```python
resource = result.contents[0]

if isinstance(resource, types.TextResourceContents):
    if resource.mimeType == "application/json":
        return json.loads(resource.text)

    return resource.text
```

The outer check confirms that the resource holds text content. When `mimeType` is `application/json`, `json.loads` turns `resource.text` into Python objects. Other text content, such as a plain text document, is returned as a string. Remember `import json` at the top of the file.